Losing as little as possible when a call fails is the goal behind the sequence of dashboard calls. Storing records before publishing means a failed publish costs no history, so an update goes `read`, `query`, `set`, then compute and publish, and the following run can render what was saved. A brand-new dashboard cannot follow that order, since its database comes into being with the artifact; the publish happens first and a `batch` write to the returned URL follows. The Claude for Manufacturing plugin prescribes both sequences in its live-dashboard rules.